**Decision guide: which period-end entry applies?**

The `financial-statements` skill in the finance plugin of Anthropic's knowledge-work-plugins GitHub repository lists common adjustments and reclassifications for period end. The situations below point to the entry it describes.

- **An expense was incurred but has not been paid.** Record an accrual. The skill names AP, payroll and interest accruals.
- **Prepaid expenses, deferred revenue or deferred costs need updating for the period.** These are deferrals.
- **Fixed assets or intangibles are on the books.** Book periodic depreciation or amortization from their schedules.
- **The allowance for credit losses needs updating.** The bad debt provision adjusts it, based on aging analysis and historical loss rates.
- **Inventory is obsolete, slow-moving or impaired.** Record a write-down as an inventory adjustment.
- **Monetary assets or liabilities are denominated in a foreign currency.** FX revaluation revalues them at period-end rates.
- **Income tax expense has not been booked.** The tax provision records the current and deferred amounts.
- **Investments, derivatives or other fair-value items are held.** Mark them to market with a fair value adjustment.
- **Long-term debt matures within 12 months.** Reclassify it to current.
- **Receivables or assets are shown gross.** Apply contra account netting, which nets allowances against gross receivables and accumulated depreciation against gross assets.
- **Entities being consolidated have balances or transactions with each other.** Eliminate those intercompany items in consolidation.

The first eight situations cover all of the skill's period-end adjustments, and the last three are drawn from its six reclassifications. The skill does not provide financial advice and asks for review by qualified financial professionals before statements are used in reporting or filings.